At a hotel's front desk, the staff assistant's system prompt is filled in on each request with the logged-in clerk's name, the time, the enabled feature flags and the client version. Claude Fable 5.2 loses its earlier reasoning on almost every turn.

Preserved thinking explains it: the Claude API checks each `thinking` block against the system prompt, tools and messages that preceded it, so any refreshed value counts as an edit.

Move per-session and per-request facts out of `system` and out of the opening message. That covers date and time, the user or account line, working directory, environment, feature flags, model and client version, and instruction files only the developer controls. Announce them once in the first user turn, or in a `role: "system"` message appended after it (a plain one needs no beta on Claude Fable 5.2). Afterwards, send only changes, as new appended messages.